An invoice-processing assistant on Claude Opus 5.5 opens PDF attachments that arrive from unknown senders. Its developer has been pasting each file's text into the system prompt, next to the company's own instructions, so that Claude sees it from the start.

Claude Opus 5.5 uses preserved thinking, the Claude Platform feature that determines which thinking blocks (Claude's reasoning from earlier turns, sent back by the app) the model can still use. In such a conversation, a file that the user wouldn't expect Claude to trust should be sent only in a `tool_result` block, the content that carries a tool's output back to Claude. The attachments belong there.

Moving them also ends the edits to `system`. A thinking block is tied to `system`, `tools`, and every earlier message, so a change to any of them fails the prefix check and can cause a 400 error.